Rate limits and data terms under Linked billing come from your organization, not the customer's. When a customer leaves their own API key for Linked billing (Claude Platform OAuth, beta), their requests run in your organization. Four arrangements on the customer's side don't apply to those requests:

* zero data retention
* business associate agreement (BAA)
* customer-managed encryption keys (CMEK)
* IP allowlist

Account for this before you move the customer.